**sec-default's nine policy and sign-in variables**

sec-default, Claude Code's built-in security mod for organizations, always pins nine environment variables at `env.set`, on every build. They move where policy and sign-in are read from or how policy's tiers compose, and a plugin a person installed (the `user` tier) is refused when it sets or unsets one:

```
CLAUDE_CODE_MANAGED_SETTINGS_PATH
CLAUDE_CODE_REMOTE_SETTINGS_PATH
CLAUDE_CODE_MOCK_REMOTE_SETTINGS
CLAUDE_CODE_DISABLE_ADMIN_ENV_UNION
CLAUDE_CONFIG_DIR
CLAUDE_SECURESTORAGE_CONFIG_DIR
USE_LOCAL_OAUTH
USE_STAGING_OAUTH
CLAUDE_LOCAL_OAUTH_API_BASE
```